To pick which HR report Claude produces with Anthropic's human-resources plugin (from the knowledge-work-plugins repository), a user types the report type after a slash command. The options are headcount, attrition, diversity or org health, and the chosen type fills the `$ARGUMENTS` slot in the invocation below, which calls the people-report skill:

```
/people-report $ARGUMENTS
```